**Q: I assumed every event I post to PagerDuty's `/v2/enqueue` needs its own fresh `dedup_key`. Is that how it works?**

Not quite. In PagerDuty Events API v2, the `dedup_key` is unique per incident, not per event. Events sent with the same key are grouped together. The endpoint reference in the `pagerduty-api` skill of Anthropic's claude-tag-plugins repository describes the field in the `/v2/enqueue` body this way:

```
"dedup_key": "<unique per incident — events with the same key group>"
```

So several events that concern one incident should share a single `dedup_key`, while a different incident gets a different key. The key is also among the three fields required when the `event_action` is `acknowledge` or `resolve`.